Opus 4.8 and Opus 4.7, as executors in the Claude API's beta advisor tool, do the task while a separate advisor model supplies strategic guidance. Either one accepts Mythos and Fable 5.2, 5.1 and 5; Opus 5.6, 5.5 and 5; Opus 4.8 (`claude-opus-4-8`) and Opus 4.7 (`claude-opus-4-7`); and Sonnet 5.6 and Sonnet 5.5. Claude Opus 4.7 can therefore advise Claude Opus 4.8, and the reverse also works. Sonnet 5, Haiku 5.5 and Opus 4.6 are not accepted and cause a `400 invalid_request_error`.